# Three ways a background call fails in a Python loop for Claude's async tools

With async tools on the Claude Messages API (on models that support them), the `status` field of a `tool_result` says where a call stands. Anthropic's Python example sends `"running"` when work has started, leaves `status` out of a successful final result, and sends `"failed"` for bad input or a raised error. Its slow tool, `run_tests`, can fail along three paths.

**Path 1: the input is invalid.** `start_tests` checks the input before it launches anything:

```python
package = tool_input.get("package")
if not isinstance(package, str):
    return {
        "type": "tool_result",
        "tool_use_id": tool_use_id,
        "content": "Missing input: package",
        "status": "failed",
    }
```

No running result is sent. Only valid input reaches `executor.submit(run_tests, package)` on the `ThreadPoolExecutor`.

**Path 2: the work raises.** When the loop collects a finished future, it reads `error = future.exception()`. If there is an error, the failed result names the package, the exception class, and the message:

```python
"content": f"{package}: {type(error).__name__}: {error}",
"status": "failed",
```

**Path 3: the application stops the work.** A `threading.Event` named `stop` interrupts the tool:

```python
stop = threading.Event()

def run_tests(package: str) -> str:
    if stop.wait(timeout=10):
        raise RuntimeError("The test run was stopped.")
    # Real output is untrusted: escape its angle brackets.
    return f"{package}: 227 passed, 1 failed (test_login)"
```

The 10-second timeout stands in for real work, and setting the event raises the `RuntimeError`. The loop keeps the package name with each running call, so the name is available for the result of a call that fails or is stopped.

A failing test isn't one of these paths. The summary `api: 227 passed, 1 failed (test_login)` comes from a run that completed, so its result has no `status`.